Ravi maintains a release-notes skill for Claude Code in his project, and the skill declares a hook in its frontmatter. When he hears that the company is about to block project hooks, he assumes the whole skill will disappear and starts planning to copy its instructions into a text file.

He can skip that. The policy is the `"hooks"` lock of the managed setting `strictPluginOnlyCustomization`:

```json
{
  "strictPluginOnlyCustomization": ["hooks"]
}
```

Under this lock the skill's frontmatter hook stops running, but the skill itself still loads. The same holds for custom commands and agents that carry frontmatter hooks. The condition is that their own surface isn't locked: `"skills"` covers skills and custom commands, and `"agents"` covers agents. If the administrator later adds `"skills"` to the array, Ravi's project skill stops loading too.